# Design note: joining Claude Code events to session transcripts

**Goal.** Rebuild a conversation message by message by matching Claude Code's OpenTelemetry events with the session transcript, the entries saved in `~/.claude/projects/*/*.jsonl`.

**Join keys.** Each class of event has a key that matches a transcript field.

| Key | Events that carry it |
| - | - |
| `message.uuid` | `user_prompt`, `assistant_response`, `api_response_body` |
| `request_id` | API events; the transcript's assistant entries store it as `requestId` |
| `tool_use_id` | `tool_result`, `tool_decision`, `assistant_response` for messages sent with a tool, and `safety_event` except at the end of a turn |

**Gaps in `message.uuid`.** A `user_prompt` event for a command dispatch lacks it, because a dispatch can yield zero messages or many. On `api_response_body` it needs Claude Code v2.1.274 or later.

**Which entry it points to.** On `api_response_body`, the UUID is that of the final transcript entry of the response. The same holds for an `assistant_response` event that has no `tool_use_id`. The next turn's `parentUuid` chains from that entry.

**Rejected key.** `event.sequence` is not a position within a session. The 0-based count restarts with each Claude Code process and runs for that process's life. After `/clear` the `session.id` is new but the count carries on, so a session's first event needn't be numbered 0.

**Risk.** Transcript entries use a format internal to Claude Code that differs from version to version. The joins above are version-specific rather than a stable contract, and a pipeline built on them can stop working with any release. The design therefore retests the joins whenever Claude Code is upgraded.